Take an agent pinned to US inference at `xhigh` effort on `claude-opus-5-6`, and send this update through the Python SDK for Claude Managed Agents (beta):

```python
client.beta.agents.update(
    agent.id,
    model={"id": "claude-opus-5-6"},
)
```

The geo pin disappears because `inference_geo` was left out, while the `xhigh` level remains because the `id` didn't change. Had the update named another model `id`, the omitted `effort` would have reset to that model's default. Both outcomes come from the update rule for `model`: the object is replaced whole, with `effort` as the single exception.